**What is the `.Select(b => b.Value)` doing before `OfType<TextBlock>()`?**

*Inherited a service that calls the Claude API from C#, and this chain appears after every request. Could someone walk through it?*

The chain pulls only the text blocks out of a response. `response.Content` is the set of content blocks that the API returned. `Select(b => b.Value)` takes each entry's `Value`, and `OfType<TextBlock>()` keeps the values that are a `TextBlock` while dropping the rest. On each survivor, `.Text` holds the text:

```csharp
foreach (var text in response.Content.Select(b => b.Value).OfType<TextBlock>())
{
    Console.WriteLine(text.Text);
}
```

It needs `using System.Linq;` and `using Anthropic.Models.Messages;`. The C# SDK also supports a version without LINQ: loop over `response.Content` and write `if (!block.TryPickText(out var text)) continue;` to skip blocks that aren't text.